A freelance developer building a virtual book club wants latecomers to see everyone else's face, without a duplicate of their own picture and without tiles for members who have switched their cameras off.

The Zoom plugin's navigation guide for the Zoom Video SDK for Web, part of Anthropic's knowledge-work-plugins repository, shows how to filter the list after a mid-session join. `client.getAllUser()` returns all participants, and `client.getCurrentUserInfo().userId` gives the app its own ID. The loop then attaches video only when both conditions hold: `bVideoOn` is true, meaning the camera is on, and the participant isn't the current user. Here `stream` is the media stream from `client.getMediaStream()`, obtained after joining.

```javascript
const users = client.getAllUser();
const currentUserId = client.getCurrentUserInfo().userId;

for (const user of users) {
  if (user.bVideoOn && user.userId !== currentUserId) {
    const element = await stream.attachVideo(user.userId, VideoQuality.Video_360P);
    container.appendChild(element);
  }
}
```